`T0123ABCD` and `C0456EFGH` are examples of Slack's own identifiers: the first, beginning with `T`, identifies the workspace that a channel is in, and the second identifies the channel itself and may begin with either `C` or `G`. The Anthropic Terraform provider, in public beta, exposes these values for a channel under another workspace as the Strings `workspace_id` and `channel_id`. Both live in the read-only `slack` attribute of `sources.reply_mode.slack_grid_channel`, which is part of the `anthropic_beta_claude_tag_slack_workspace` resource.